The Verification Portal is where a platform creates or links its second organization for Enterprise Frontier Safeguards (EFS), provided the portal offers an organization for customer use. That second organization carries customer traffic without protected health information (PHI) on Claude Platform. If the portal offers no such organization, ask your Anthropic account team. Once you have accepted the terms, set up EFS and onboard customers in the second organization.